`mcp__tickets`, `ant__lookup` and `edit` would each earn a 400 from Claude Managed Agents if used for a tool that your application executes. The first two fail because of how they start, since `mcp__` and `ant__` are disallowed prefixes. The third fails because `edit` is already a built-in agent tool, the one that performs string replacement in a file. These restrictions apply to the `name` field of a tool declared with `"type": "custom"`.